**Troubleshooting the advisor in Claude Managed Agents**

These entries cover the advisor in Claude Managed Agents (beta): the model, enabled in an agent's `multiagent` block, that a session's primary thread consults for help with planning, getting unstuck, or a review before it finishes.

**A 400 appears after moving the agent to Claude Fable 5.2 or Claude Mythos 5.2.** The earlier advisor is probably still configured. Agents on those two models take `claude-fable-5-2` or `claude-mythos-5-2` as advisor and nothing else:

```json
{"type": "enabled", "model": "claude-fable-5-2"}
```

**A 400 appears after listing a new agent.** Check its name. While an advisor is enabled, `anthropic.advisor` is reserved, and an agent literally named that cannot be listed. Give it a different name.

**`claude-opus-4-8` is rejected as the advisor.** This plaintext advisor, whose advice clients can read, requires the agent's own model to be `claude-opus-4-8` or below. An agent on Claude Opus 5 or later, Claude Sonnet 5.5 or later, Claude Fable 5.2, Claude Mythos 5.2, Claude Fable 5.1, or Claude Mythos 5.1 is limited to redacted advisors, whose advice the client cannot read.

**The coordinator's `list_agents` output omits the advisor.** This is expected. The advisor is not a roster agent (a subagent the coordinator delegates to), so that tool does not see it and `send_to_agent` cannot message it.

**A subagent never asks the advisor for help.** Roster agents are unable to consult it. Consultation is available to the primary thread alone.